**Annotated table: two Claude Fable versions at three effort levels**

Effort is the Claude Platform setting that trades cost for intelligence. The table pairs score with token cost per task from Anthropic's DeepResearch Bench II measurement of November 3, 2026. It covers the 44 research tasks that every setting answered and that Claude Opus 4.6, the judge, fully graded. Claude Fable 5.2 was run before its release.

| Effort | Claude Fable 5.1 | Claude Fable 5.2 | Score change | Cost change |
| --- | --- | --- | --- | --- |
| `low` | 60.2%, $3.85 USD | 54.5%, $1.50 USD | -5.8 points | 61% less |
| `medium` | 62.1%, $4.77 USD | 55.0%, $2.20 USD | -7.0 points | 54% less |
| `high` | 62.5%, $6.10 USD | 57.7%, $4.86 USD | -4.7 points | 20% less |

Differences were computed task by task before rounding, so they can differ slightly from a subtraction of the printed scores.

**Across a row**, the newer version was cheaper and scored lower at all three levels. Its saving was smallest at `high`, where the score deficit was also smallest.

**Down the Fable 5.1 column**, most of the gain arrived early. Going from `low` to `medium` added 1.9 points (95% interval 0.6 to 3.1), out of 2.3 points (1.3 to 3.3) for the whole step to `high`.

**Down the Fable 5.2 column**, the gain came late. The 0.6 points for `medium` over `low` had an interval of -0.6 to 1.8, which includes zero. Reaching `high` added 3.3 points over `low` (1.7 to 4.9) at about 3.2 times the cost.

**Against the smaller models**, Fable 5.1 at `high` finished 2.8 points above Claude Opus 5.5 at `medium` (1.4 to 4.3) and 5.2 points above Claude Sonnet 5.5 at `high` (4.0 to 6.5).